A theater production manager tracks dozens of small jobs that come out of crew meetings. Before connecting Wispr Flow to Claude, he wants to check whether Claude can only look at his to-do items or can also write and change them.

The tool list for the Wispr Flow integration in the Claude marketplace has four task tools:

```
add_task
get_task
search_tasks
update_task
```

Two of the names, `get_task` and `search_tasks`, are about retrieving tasks. The other two, `add_task` and `update_task`, are about writing them. This matches the listing's description, which says Claude can create, update and search action items. The manager can therefore ask Claude to add a job such as repainting a set wall, find it again later and update it.